`@Claude what can you access from this channel?` is a question to send in Claude Tag before delegating a task. It helps a user confirm that Claude can reach the tools, files and threads that the work depends on from that particular workspace channel. When the answer shows that something necessary is missing, the user has two options: move the task to a channel that does have it, or ask an admin to connect the tool.